When Anthropic-bound nonessential traffic from Claude Code is blocked, you can still gather ratings from the "How is Claude doing?" session quality survey in your own OpenTelemetry collector. Set `CLAUDE_CODE_ENABLE_FEEDBACK_SURVEY_FOR_OTEL` to `1`, and ratings are emitted as OTEL events to that collector alone, with nothing from the survey going to Anthropic. Unless one of `DO_NOT_TRACK`, `DISABLE_TELEMETRY` or `CLAUDE_CODE_DISABLE_NONESSENTIAL_TRAFFIC` is set, the variable does nothing. It is also overridden by the organization product feedback policy and by `CLAUDE_CODE_DISABLE_FEEDBACK_SURVEY`.